An archaeology field school catalogs finds with an agent that launches multi-phase jobs. Its job table marks every job "ended" as soon as a supervisor cuts the agent off, based only on the fact that the app sent the stop.

The app uses Claude Managed Agents (beta) with dynamic workflows turned on for the agent. The stop is a `user.interrupt` event, which stops the agent while it runs but ends no workflow run. Marking the jobs as ended is therefore unfounded.

With dynamic workflows on, `workflow_run.*` events arrive on the session's stream, the one that the app already reads. The table should add a row on `workflow_run.created` and close it on `workflow_run.status_ended`, matching by `workflow_run_id`. A pause after an interrupt might not send `workflow_run.status_idle`, so the table cannot count on that event.